An Enterprise Admin API key isn't restricted to the scopes of one API. Scopes, the permissions selected for a key, can come from several APIs and sit on the same key. A key can hold `read:analytics`, which reads reports through the analytics APIs, alongside `read:spend_limits`, which reads the spend limit that applies to each member through the Spend Limits API.